**Connect timeouts and read timeouts on a token refresh**

The two kinds of timeout call for opposite handling when you refresh a customer's OAuth tokens in Linked billing, part of the Claude Platform OAuth beta. A connect timeout, like any failure to reach `auth.claude.com`, means the refresh token wasn't sent, so you can send it again later. A read timeout means no answer came in time and the refresh might still be running, so don't send the token again. After a read timeout, or a lost answer that you can't recover, stop refreshing that customer and link them again.